Crash reports from a bike-share app arrive through a feedback form, and each one launches a coding agent. To keep the pipeline simple, the developer reuses one sentence as the target for all of them. That sentence never says which crash is meant.

Claude Managed Agents (beta) calls such a target an outcome: a `user.define_outcome` event with a `description` and a `rubric` that a separate grader scores. Normally the event alone starts the agent and no message accompanies it. A generally worded outcome like "fixes the reported bug" is the exception, because it needs the bug report itself.

Both events go into one `initial_events` array, the list that seeds a session at creation. Order matters: the `user.message` holding the crash report comes first, and the `user.define_outcome` comes second. That array may contain only one outcome event, and omitting its `rubric` causes a 400.